Prompt caching and programmatic tool calling are two techniques for cutting the cost of input tokens in tool use with the Messages API. They matter because input tokens growing with every tool result is one of the problems that shows up once basic tool use with Claude works. Both techniques are taught in the Claude Academy course "Tool use with the Messages API" as part of making tool use cheaper to run.